**Which allowed-folder list applies in Claude Desktop when we have mixed operating systems and SSH?**

*Our company runs both Macs and Windows PCs, and some developers connect to other machines over SSH from Claude Desktop. I'm lost on whose folder list counts.*

When an Enterprise plan owner limits workspace folders in Organization settings > Capabilities (a beta control that needs Claude Desktop 4.29.0 or later), every computer follows the list for its own operating system. A Mac uses the macOS list and a Windows PC uses the Windows list. For SSH, the deciding machine is the one where the session begins: a developer who starts an SSH session from a Mac is held to that Mac's list, whatever the remote computer runs. Localhost SSH is blocked whenever folders are limited.